**Questions and Answers: Referrals, Deals and Finances in EULER**

*What is EULER?*
It is a plugin available in the Claude marketplace. With it, users manage their partner program and reach their Partner Data Lake, as the listing calls their partner data, through Claude.

*Which EULER tools relate to referrals?*
There are five: `referrals`, `submit_referral`, `get_outbound_form`, `send_outbound_referral` and `resolve_referral`. Three of these names pair a verb with a referral (submit, send and resolve), one is the plain noun `referrals`, and one refers to an outbound form.

*Which of the referral tool names contain the word "outbound"?*
Two do: `get_outbound_form` and `send_outbound_referral`.

*Does EULER have tools for deals?*
Yes. Its tool list includes `get_search_deals` and `manage_deals`.

*What about charges, invoices and commissions?*
Each of these subjects has a tool named for it in the EULER plugin: `charges_lookup` for charges, `company_invoices` for invoices and `commissions` for commissions.

*How many referral, deal and financial tools does that make?*
Ten. The five referral tools are joined by five deal and financial tools, namely `get_search_deals`, `manage_deals`, `charges_lookup`, `company_invoices` and `commissions`.

*How are these tools presented in the marketplace?*
EULER's listing gives them by name under the heading "Tools," below a short description of the plugin and an "Add to Claude" link.